A `thinking` block may be the first thing in a response from Claude Sonnet 5.6, which runs all requests with adaptive thinking. This matters for applications that ran Claude Sonnet 5.5 with thinking off. After their requests are switched to adaptive thinking, the Claude API can accept them with no error while the application still breaks on the response. The fix belongs in the code that reads responses, which has to be updated to handle leading `thinking` blocks.